A chess coach has two accounts on a game-analysis site. He adds the site's connector in Claude, picks **Continue with Claude**, and his email address matches his coaching account, which must be logged in to before it can be linked. At the login prompt he types the password for his other account instead.

The site should not link that one. In connector sign-up, part of signing in with Claude (a beta service), your server looks for an account by the ID token's `sub` and then by email address. When the matching account needs a login first, keep Claude's request, the saved authorization request for access to his account, and ask for a new login.

If he logs in to the matching coaching account, link it and continue at your permission screen, where he allows Claude access. A login to any other account is left unlinked.